# The Shape of a Task 1 Company Research Report

The initiating-coverage skill is part of the equity-research plugin in Anthropic's `anthropics/financial-services` GitHub repository. Its first task, Company Research, produces a written document about one company, and the skill fixes that document's layout with a template.

The report begins with a short header block and a table of contents:

```
COMPANY RESEARCH REPORT: [Company Name]
Date: [Date]
Analyst: [Your name if applicable]
```

The analyst line is optional. At the other end of the document, after all the analysis, a section titled DATA SOURCES lists every source used, each with its date and URL.

Nine numbered sections sit between the header and the source list. The first five concern the company itself: Company Overview, Company History, Management Team, Products & Services, and Customers & Go-to-Market. The sixth, seventh and eighth look outward, covering the Industry Overview, the Competitive Landscape and the Market Opportunity (TAM), where TAM stands for total addressable market. Risk Assessment comes ninth and last.

Once finished, the document has four uses. It can be read on its own as a company analysis. Task 2, Financial Modeling, draws on it for the business context behind projections. Task 4, Chart Generation, takes data from it for company and competitive charts. Task 5, Report Assembly, treats it as a foundation and copies its Company 101 sections verbatim, so the wording written in Task 1 is the wording that appears in the assembled report.